Compaction that keeps recent turns is an option of compaction on demand, a beta Claude API feature. The summary covers only the older turns, and the latest ones stay word for word. Use it when the last few turns must reach Claude unchanged. Compaction at a token threshold, also in beta, gets the same result by another route: pause after compaction, then reinsert the recent turns.